**I assumed I have to describe my design taste to Claude in words. I'm terrible at that. Any alternative?**

**Answer:** Words are not the only route, because Claude can pick up your aesthetic direction from files you upload. Take screenshots of portfolios you admire and attach them as PNG images. If you have UI code snippets, meaning bits of interface code from designs you like, those help as well. Both show Claude the style you want for your webpage. In your prompt, point to the uploads and tell Claude to use them to understand your aesthetic preferences. A short comment on what you like in them, such as an organic, hand-crafted quality with unexpected details, can go in the same message.